**Q: Could Claude Opus 5.6 look at my architecture diagram and draw me an improved version as an image?**

A: It can look at the diagram, but it won't return a picture. Claude Opus 5.6 (`claude-opus-5-6`) accepts text and images as input and produces text as its only output, so the improved design would come back in written form. The job otherwise suits the model, since vision-heavy workflows and complex systems engineering are among its typical uses, alongside computer use and large-scale refactoring. You have a context window of 1M tokens for the diagram and supporting material, and a reply can run up to 128K output tokens on the synchronous Messages API.